Greta is writing a Claude Code mod and plans to tidy up by resetting the look of the session automatically whenever her mod finishes its work. A tester complains that this also wipes the colors and sound set by a different mod.

A Claude Code session has a single theme, shared by all mods. Whenever a mod calls `$.theme.set`, it replaces the session's backdrop, colors, message style, and sound. Whenever a mod calls `$.theme.clear()`, those are removed, regardless of which mod set them. Both calls need Claude Code v2.1.319 or later.

For that reason a mod should call `$.theme.clear()` only at the user's request. Greta moves the call into a command the user chooses to run:

```javascript
on('command.run', { command: 'plain' }, async ($) => {
  const cleared = await $.theme.clear()
  return { text: cleared.reason }
})
```